A developer who cannot install the command-line tool, or chooses not to, can still set up Claude Managed Agents with an SDK script that runs once. It creates the environment first with `environments.create()`, the agent second with `agents.create()`, and the IDs are saved for later. The file-based route has two conditions to know. Users of Claude Platform on AWS set `ANTHROPIC_AWS_WORKSPACE_ID` and `AWS_REGION` instead of running `ant auth login`. Also, `ant --version` must report 2.18.0 or later before the setup relies on `ant apply`.